**Q: Our cost calculator hardcodes prompt cache reads at 10% of the input price for every Claude model. That's still right, isn't it?**

Only for some models. The share of the base input price that a cache read costs depends on the model:

| Cache read cost | Models |
| :---- | :---- |
| 2.5% | Claude Fable 5.2, Mythos 5.2, Fable 5.1, Mythos 5.1 |
| 5% | Claude Opus 5.6, Opus 5.5, Sonnet 5.6, Sonnet 5.5 |
| 10% | Other models, such as Claude Haiku 4.5 |

Your constant is correct for Claude Haiku 4.5, where 10% of $1 gives $0.10 per million tokens. For Claude Opus 5.6, 5% of its $4 input price is $0.20, so a flat 10% would double the estimate. Make the rate a per-model lookup.